All a beekeeping app has is an identifier, `file_011CNha8iCJcU1wXNR6q4V8w`, for a hive-inspection table held on Claude Platform. One screen should show the table as text and another should pipe it into a parser, and the C# developer is unsure what fetching it gives back.

`client.Files.Download`, part of the Files API, takes the file ID as a string and returns an `HttpResponse`. The content is read from that response in a second step. `ReadAsStream()` yields a stream, which suits the parser, and `ReadAsString()` yields text, which suits the display screen.

```csharp
AnthropicClient client = new();

using var download = await client.Files.Download("file_011CNha8iCJcU1wXNR6q4V8w");
await using Stream body = await download.ReadAsStream();
```

Since the Files API is out of beta, the request carries no beta header. The Anthropic C# SDK must be version 12.41.0 or later.